**Q: Resuming a Claude Code session with `-p`. Can I skip the deferred tool call?**

You can, on Claude Code v2.1.328 or later. Set the environment variable `CLAUDE_CODE_DISABLE_DEFERRED_TOOL_RESUME` to `1`, and Claude Code skips a deferred tool call when you resume or continue with `-p`.

```bash
export CLAUDE_CODE_DISABLE_DEFERRED_TOOL_RESUME=1
```

Two limits apply. First, skipping the call doesn't block it, because Claude can still repeat the call. Second, the variable is ignored in a settings `env` block, so adding it to `settings.json` has no effect. Export it in the shell before launching `claude`, as shown above.